**Q: A reviewer wants effort written out explicitly in our config. Today we omit it. Will adding it bust our Claude prompt caches?**

Not if the value you write is the model's default. The Claude API treats an explicit `output_config.effort` equal to the model's default effort as equivalent to leaving the field out, so pinning the default costs nothing in cache invalidation.

Any other value is a real change. Altering top-level effort between requests behaves like altering thinking parameters: the messages cache is always invalidated, and on models that render the thinking configuration ahead of tools and system, those caches go too. Confirm the default for the specific model you call, write that value, and keep it fixed for the route.